A cloud architect is tired of waiting to try each newly released model. He asks how other companies reach Claude and what decided their route.

AppFolio, a real estate software company, chose to implement Claude through Amazon Bedrock, with AWS as its partner. In Anthropic's case study, Chief Scientist Christfried Focke gave two reasons: "The security part is very important, as well as being able to test models quickly." He added, "Amazon Bedrock lets us test new models the day they're released. It's become an essential part of our development process."

According to the study, AppFolio's centralized infrastructure combined with Amazon Bedrock's capabilities allows the company to rapidly test and deploy new AI features while maintaining enterprise-grade security and compliance.